**Added `group_by[]=tags.claude_project[cost_code]` to my Claude usage request and now it fails. What should I check?**

Tag grouping on the beta endpoint `GET /v1/organizations/analytics/usage` has several restrictions, which apply to both `tags.claude_project[<key>]` and `tags.claude_apps[<key>]`.

Start with the key. A request that groups by a tag gets a 400 when it uses a parent organization's API key, and also when the organization can't use these tags.

Next, look for RBAC groups in the request. A tag can't be combined with `group_by[]=rbac_group_id` or with the `rbac_group_ids[]` filter, so remove one or the other.

Finally, check the dates. Grouping by a tag carries the same date-range limits as the `claude_project_id` field, which can be lower than the usual 31 days and can require an explicit `ending_at`.